A team with an application pinned to a retired Claude model has to match the model to the platform that keeps it. For Claude Sonnet 4.5, that is Amazon Bedrock (bedrock-runtime). Claude Opus 4.1 has two options, Bedrock and Google's managed offering. Claude Opus 4 and Claude Sonnet 4 have just one, the Google-managed platform, whose full name is Claude Models on Google Cloud (Google managed).